"Exactly one tool call" and "at most one tool call" are different guarantees in the Claude API, and model support decides which is available. The strict one comes from setting `disable_parallel_tool_use` to `true` in a `tool_choice` object whose type is `any` or `tool`. Models without forced tool use reject both of those types with a 400 error. On those models the fallback is the looser guarantee, where a response contains one tool call or none. Its `tool_choice` value is:

```json
{"type": "auto", "disable_parallel_tool_use": true}
```